Mei-Ling is writing a small internal tool with a button that starts a code cleanup job, and when the call fails her tool shows only "something went wrong." The button calls Claude Code's experimental routine fire endpoint, `POST https://api.anthropic.com/v1/claude_code/routines/{routine_id}/fire`, which starts a run of a routine (a saved prompt, repositories and connectors in Claude Code on the web).

Failures from this endpoint come in the standard Anthropic error envelope, so she can parse them:

```json
{
  "type": "error",
  "error": {
    "type": "not_found_error",
    "message": "<string>"
  }
}
```

The outer `type` is `error`. The inner `error.type` names the kind of failure, such as `not_found_error` for a routine that does not exist or `authentication_error` for a missing or mismatched token. Mei-Ling can branch on that inner value and show `error.message` to her users. The API is experimental, so response shapes might change.